Claude artifacts installed as apps, a beta feature of Claude Desktop on Mac and Windows, don't start with full access to the computer on Team or Enterprise plans. On both plans, that access is off until an admin turns it on. Anthropic's Claude changelog stated this default on November 24, 2026, when it announced that artifacts could be installed as desktop apps.